**Q: Can I point the Python Agent SDK at a plugin hosted on a URL, or does it have to be on disk?**

It has to be on disk. The Python Agent SDK (`claude-agent-sdk`) describes each plugin to load with `SdkPluginConfig`, a TypedDict that has exactly two fields:

```python
class SdkPluginConfig(TypedDict):
    type: Literal["local"]
    path: str
```

The `type` field must be `"local"`, because local plugins are the only kind currently supported. The `path` field names the plugin directory and accepts either an absolute or a relative path. There is no URL field, so the plugin's files need to be in a directory before you reference them, as in `{"type": "local", "path": "./my-plugin"}`.